**Q: Does our Claude Desktop bootstrap URL have to be reachable from the public internet?**

No, and it's better if it isn't. Managed devices being able to reach it is enough. Host the bootstrap server, the endpoint that returns each user's Claude Desktop configuration, on your private network: a VPC, the corporate intranet, or behind your zero-trust access proxy.

The reason is what the response may contain. It can carry inference credentials, so an endpoint that is unauthenticated or under-authorized leaks those credentials to anyone who can reach the URL. Private hosting comes in addition to authenticating and authorizing each caller.